**Getting more than "403" into the log**

An overnight job that relabels permission groups failed, and all that Rafael, the site reliability engineer on call, could see in the log was "403". The script recorded the HTTP status and threw the response body away.

The job uses the Claude API's beta Update RBAC Group endpoint, `POST /v1/organizations/rbac_groups/{rbac_group_id}`, which renames an RBAC (role-based access control) Group in a Claude Enterprise organization. This endpoint can return the error code `sandbox_egress_restricted` with HTTP status 403. The code sits in the response body, at `error.details.error_code`.

Rafael changes the script to parse the body and log that field next to the status. He keeps a fallback branch too, because the endpoint can also return the API's general HTTP errors. His runbook lists the endpoint's limits: Claude Enterprise organizations only, and no changes to groups provisioned by an identity provider (source type `"scim"`).